`ANTHROPIC_WORKSPACE_ID` is required in a Kubernetes pod using Claude API Workload Identity Federation (WIF) when the federation rule covers multiple workspaces. It sits beside four other variables, which give the projected token's path, the rule ID, the organization's UUID and the Anthropic service account ID:

```yaml
env:
  - name: ANTHROPIC_IDENTITY_TOKEN_FILE
    value: /var/run/secrets/anthropic.com/token
  - name: ANTHROPIC_FEDERATION_RULE_ID
    value: fdrl_...
  - name: ANTHROPIC_ORGANIZATION_ID
    value: 00000000-0000-0000-0000-000000000000
  - name: ANTHROPIC_SERVICE_ACCOUNT_ID
    value: svac_...
  - name: ANTHROPIC_WORKSPACE_ID
    value: wrkspc_...
```